**Secret rotation for MCP Events webhooks**

Secret rotation in the MCP Events extension (SEP-3415, created 2026-10-05) is driven by the client: it supplies a new `delivery.secret` on an `events/subscribe` refresh call, and the idempotent upsert replaces the stored one. There is no server-initiated rotation. For a short grace window the server SHOULD sign each delivery with both the old and the new secret, putting space-delimited signatures in `webhook-signature`:

```
v1,<sigA> v1,<sigB>
```

The receiver accepts the delivery if any of the signatures verifies.